"Why does the edition number go up whenever I reword the instructions?" asks a developer who maintains a stock-counting assistant for a chain of hardware stores. She expected her edit to overwrite the old settings in place.

Claude Managed Agents works differently. An agent, the persistent object that holds the model, system prompt and tools, is immutable per version. An update that changes the agent leaves the existing version untouched and produces a new one, so the rising number she sees is normal. In the Java SDK, where Managed Agents sits under `client.beta()`, a session can name both the agent ID and the version it should use:

```java
var session = client.beta().sessions().create(SessionCreateParams.builder()
    .agent(BetaManagedAgentsAgentParams.builder()
        .id(agent.id())
        .version(agent.version())
        .build())
    .environmentId(environment.id())
    .build());
```

Here `agent` and `environment` are objects she created earlier.